**Q: What kind of stress test does the LSEG bond relative value command run? Curve twists, parallel moves, something else?**

Parallel moves. For its scenario analysis, step 5 of `/analyze-bond-rv` in the LSEG Financial Analytics Plugin tells Claude to call the `yieldbook_scenario` tool with five parallel rate shifts: -100bp, -50bp, 0bp, +50bp and +100bp, where bp stands for basis points. The set is symmetric, with two downward shifts, two upward shifts and an unchanged case in the middle. Under each of the five scenarios, Claude is to extract the price change and the P&L (profit and loss). Those results feed the scenario P&L table in the command's final report.